Upgrading from Claude Opus 5.5 to Claude Opus 5.6 can fail for a reason outside the request body. The older model asks nothing about data retention, and the same is true of Claude Sonnet 5.6. Claude Opus 5.6 does: under zero data retention (ZDR) without Anthropic's authorization for this model, the Claude API answers with a 400 saying "In order to access this model, your organization or workspace must have data retention enabled." On a cloud platform, 30-day retention may have to be switched on first.